**Review comments: draft onboarding guide for Claude Code and Cowork**

The draft under review is for members of a Claude Enterprise organization with the HIPAA configuration applied. That setting brings local Claude Code and Cowork sessions under the Business Associate Agreement (BAA) with Anthropic. Protected health information (PHI) may go only into features the BAA covers.

> "Once an Owner enables Google Drive and Gmail, you can use them with PHI."

This is incorrect. Connectors, including Google Drive, Gmail, Google Calendar, and custom connectors, are off until an Owner turns each one on in Organization settings > Connectors. Enabling one makes it usable but doesn't bring it under the BAA. The built-in GitHub integration follows the same pattern. Members must keep PHI out of all of them.

> "Local MCP servers run on your machine, so they're covered."

A local MCP server is one that a member configures on their own computer, and it isn't covered. No Owner action is needed to use one: these servers are available unless managed settings or the Claude Desktop policy turn them off. Add an explicit warning to keep PHI out.

> "Allowlisted desktop extensions are approved for PHI."

The allowlist controls availability only. A desktop extension is off until an Owner adds it to the Desktop extension allowlist in Organization settings > Connectors, and it remains uncovered afterward.

> "A Claude Console API key works the same as signing in."

Claude Code does run with a Console API key, but those sessions don't get the HIPAA configuration. They are covered only when the Claude Console organization has zero data retention (ZDR) enabled, and then ZDR is what provides the coverage. If that Console organization lacks ZDR, the session isn't covered. State both cases.